**My Claude Tag request has been queued in Slack, and I just remembered a detail I left out. I figured I'd open a fresh thread with the full request, since that might also get me going faster. Good idea?**

A fresh thread won't speed anything up. When Claude Tag has posted "Still waiting for available capacity" in a Slack thread, starting a new thread only puts a second session in the queue behind your first one.

Stay in the original thread instead. Give it a few minutes, and add the missing detail by @-mentioning Claude there. If several more minutes pass and Claude still hasn't begun, report it to your Claude admin, meaning the person who manages your organization's Claude account at claude.ai, who is often not your Slack administrator.